The platform group at a port-crane operator signs its own server certificates, and its Claude Enterprise MCP tunnel serves one of them from a Helm install on release 3.0.0 or later. A developer reaches for the usual Kubernetes secret command to identify the install's certificate authority (CA).

An install with your own server certificate doesn't use the Helm or Docker Compose fingerprint command, on any deployment. The developer instead locates the `ca.crt` of the CA that signed this install's deployed `tls.crt`, which might not be the newest CA. From the directory that holds that `ca.crt`, he prints its SHA-256 fingerprint:

```bash
openssl x509 -in ca.crt -noout -fingerprint -sha256 | cut -d= -f2 | tr -d : | tr A-F a-f
```

The resulting 64 hexadecimal characters show which CA under **Certificates** on the tunnel's page belongs to the install. Earlier releases get the fingerprint from the Anthropic account team.